Priya runs IT for a regional clinic network on Claude Enterprise. Her analysts want Claude working on files on their own laptops, and she needs to know how that work can fall under the clinic's contract with Anthropic.

The setting she needs is the HIPAA configuration. It is an organization-level setting in Claude Enterprise that brings Claude Code (local mode) and Cowork (local mode) under the organization's Business Associate Agreement (BAA) with Anthropic. The Primary Owner applies it to both products.

"Local mode" has a narrow meaning. The session must run on a member's own computer, in one of three places:

- Claude Code in the terminal
- Claude Code in the Code tab of Claude Desktop
- Cowork in Claude Desktop

Priya can give her analysts those three places as the definition of local mode.